**To save time on the CA check for our Claude Enterprise MCP tunnel, can I skip the stopped install and pull just one fingerprint per cluster?**

No on both counts. The check compares the certificate authority (CA) fingerprints your installs use with **Certificates** on the tunnel's page, and it needs a fingerprint printed for each install of the tunnel. Stopped installs count. Installs that share a cluster or a host count individually as well, so two installs in one cluster mean two fingerprints to print.

One relationship helps when you read the results: an added host uses its first host's CA, so expect its fingerprint to match the first host's. If a listed CA is still unaccounted for after the comparison, take it to an Owner.